**Keeping 50+ page fetches out of the context window**

A deep-research agent may fetch more than 50 pages while answering one question, enough to flood its context window. The Claude Cookbook agentic search loop on the Messages API avoids this by issuing searches and fetches from inside the code execution sandbox, where Claude's code invokes the `web_search` and `web_fetch` server tools. Access to those two tools and to `code_execution` must be available on the API key. This technique is called programmatic tool calling.